Priya runs IT for a logistics firm on the Claude Enterprise plan, where her role is Admin. Her director asked her for two things: which teams use Claude, and what it cost last month. She found the activity numbers but could not find any cost figures.

The feature she is using is usage analytics, which lets an organization on a Claude Team or Enterprise plan track team activity, feature adoption and spend from the admin dashboard and export detailed reports. Access depends on role. On Team plans, Owners and Primary Owners can see it. On Enterprise plans, Owners, Primary Owners and Admins can see it, but Enterprise Admins can view all analytics except Spend. Priya can answer the adoption question herself. For the cost question, she needs an Owner or the Primary Owner of her Enterprise organization.